Every time Hannah, a QA tester, opens `/plugin` in Claude Code, a warning appears about a plugin catalog she added long ago, and that catalog no longer loads:

```text
known_marketplaces.json has an entry named "claude.code.plugins", another spelling of the reserved marketplace name "claude-code-plugins", so it is ignored. Remove it with: claude plugin marketplace remove claude.code.plugins
```

When a marketplace is already registered under another spelling of a reserved name, its entry stops loading, and `/plugin`, `claude plugin install`, and `claude plugin update` all show this warning. She can clear it in two ways. One is the command the warning gives:

```bash
claude plugin marketplace remove claude.code.plugins
```

That command also uninstalls the marketplace's plugins and deletes their data, options, and secrets where it can. The other way is removing the entry from `~/.claude/plugins/known_marketplaces.json`.